Lookback, in Claude prompt caching, matches prior writes and pays no attention to how stable the content is. It is the backward walk from a `cache_control` breakpoint that tests each earlier position for an existing cache entry. Entries come into being only at breakpoints. Blocks that sit behind a breakpoint and never change still give no hit, unless some earlier Messages API request put a breakpoint on one of those positions and so wrote an entry there.